**Curious about the internals: what actually sits behind the enum constants in Anthropic's Ruby gem when my program runs?**

Primitives. The Anthropic Ruby SDK calls them "tagged symbols": at runtime they are always primitive values, while their Sorbet type carries the enum's tag. Take the service tier constant:

```ruby
puts(Anthropic::MessageCreateParams::ServiceTier::AUTO) # the value is :auto

T.reveal_type(Anthropic::MessageCreateParams::ServiceTier::AUTO)
# Revealed type: T.all(Anthropic::MessageCreateParams::ServiceTier, Symbol)
```

So the value is the symbol `:auto`, and its revealed type is both `ServiceTier` and `Symbol`. The reason for this design is a dependency choice. The SDK does not depend on `sorbet-runtime`, so it cannot provide Sorbet `T::Enum` instances and offers tagged symbols in their place.